**Claude-SearchBot**

Claude-SearchBot is the Anthropic web robot that navigates the web to improve the quality of search results for users. It analyzes online content specifically to enhance the relevance and accuracy of search responses. Disabling Claude-SearchBot on a site prevents Anthropic's system from indexing that site's content for search optimization. The result may be reduced visibility and accuracy for the site in user search results.